**Q: `CanStartRawRecording()` returns an error in my Zoom bot. I'm guessing this is an account permission thing and not my C++. Am I on the right track?**

Yes. The Meeting SDK Bot (Linux) guide in the Zoom plugin (partner-built, in anthropics/knowledge-work-plugins) treats an error from `CanStartRawRecording()` as raw recording permission being denied, and its fix is in account settings.

An admin goes to Admin → Account Settings → Meeting → In Meeting (Advanced) and enables "Allow access to raw data (audio, video, sharing) for Meeting SDK". The guide adds a condition: this requires a "Raw Data" entitlement from Zoom support. If the account lacks that entitlement, the admin has to obtain it from Zoom support.